The claims check is the step that follows signature verification for a Sign in with Claude (beta) ID token. Anthropic's ES256 or RS256 signature lets the app confirm that the token is real, and once that signature passes, the app goes on to check the ID token's claims. The order holds whether a library verified the signature or the app did so itself.